**Q: If stronger Claude models can be cheaper at low effort, should the very top frontier tier be the first row of my cost grid?**

Usually it stays outside. In a cost-reduction search over model tiers and effort levels, the frontier tier above the default top row, where one exists, is an extension to the grid. It has repeatedly priced above the top row's medium-effort cell, and in one measured migration it cost about 7× the eventual winner. Treat it as a quality probe instead of a cost candidate. The decision is made per workload by a cost-plausibility screen, which projects a tier's low-effort cost against the next tier down's medium cell and keeps the tier in the grid when in doubt.